`history.Current().ID` is the ID of the past event that the `ListAutoPaging` iterator currently points at. A Go client reconnecting to a Claude Managed Agents session stores each of these IDs as a key in a `map[string]struct{}`, which later lets it skip duplicates on the live stream. It inspects `history.Err()` before tailing begins.

```go
seenEventIDs := map[string]struct{}{}
history := client.Beta.Sessions.Events.ListAutoPaging(ctx, session.ID, anthropic.BetaSessionEventListParams{})
for history.Next() {
    seenEventIDs[history.Current().ID] = struct{}{}
}
if err := history.Err(); err != nil {
    panic(err)
}
```